A hotel booking startup hosts its code on a Git server that isn't GitHub. A developer wants an agent session to begin with that code in place and assumes she needs a separate integration for her host.

Self-hosted Claude Managed Agents uses one resource type for any Git host: `github_repository`. Despite the name, it isn't limited to GitHub. When she creates the session, she adds a `github_repository` resource with the repository's HTTPS URL and an access token. The host must already be allowed in the server's settings file under `git.allowed_hostnames`.

The requests in the Accessing GitHub guide for Claude Managed Agents also work on the self-hosted server. That includes token rotation, so she can use the same request when the token needs replacing.